**Two checks for a Claude fallback list on Foundry**

Every fallback target for a refused Claude request on Microsoft Foundry should pass two checks. First, the deployment belongs to a different model than the one that declined. Second, it isn't a fast mode variant. The second check exists because Foundry exposes fast mode through its own model IDs, so look for `-fast` and pick a deployment that lacks it. Both apply to client-side fallback through the SDK middleware and to retries you code yourself.